**Writing paths in hook and MCP server commands**

Paths inside a hook's command or an MCP server's command have to be spelled out completely, starting at the plugin's installation directory, for the Claude plugin directory to accept them. Claude Code supplies that directory as `${CLAUDE_PLUGIN_ROOT}`, so a path reads like `${CLAUDE_PLUGIN_ROOT}/server.py`. Wildcards, command substitutions, any other variable, and inline programs like `python3 -c` all stop the submission, and the developer portal titles the block **Command path can’t be followed**.